A student polling a long build keeps stopping her recurring task at lunch and starting it again afterward with the same instructions. She worries her usage report will show a scatter of small entries, and she plans to add them together by hand. That work is unnecessary in Claude Code. The Loops part of the `/usage` plan breakdown lists heavy `/loop` and other session-scoped scheduled tasks from recent terminal sessions, and Claude Code identifies each row by the task's prompt. A loop that she stops and then re-creates therefore remains a single row.

The Loops rows need Claude Code v2.1.242 or later and a Pro, Max, Ultra, Team, or Enterprise plan. She runs `/usage` at the Claude Code prompt and finds her build check listed once.